Leaving GitHub and GitLab out of the egress allowlist `allowedEgressHosts` doesn't prevent Claude Desktop on third-party (3P) from reading a Code session's pull request or merge request status there. The app relies on the `gh` and `glab` sign-ins that belong to the user, and the list places no limit on these reads. An administrator who wants the GitLab and Gerrit reads to end sets `disableNonessentialServices` to `true`.